**The manual download inside an automated EFS setup**

Even a scripted setup includes one visit to the Claude Console, because the Terraform file for a Google Cloud Storage bucket comes from there. This holds for customer-owned storage in Enterprise Frontier Safeguards (EFS), a beta feature that keeps Sealed Safety Data in your own cloud account. The scripted order is register, download, apply, activate, and the first and last of those go through the Admin API. Working without the API, you download the file, apply it and test what it created.